After a rebrand, a design lead at a retail chain sees that the organization's logo in Claude has gone missing, and nobody on the team admits to touching it. She asks the admin to find out whether it was removed or swapped.

The Compliance API activity feed distinguishes the two. In `GET /v1/compliance/activities`, `organization_icon_deleted` records that the organization's custom icon was deleted, and `organization_icon_updated` records that a custom icon was uploaded or replaced. The admin can pull both types in one request:

```
GET /v1/compliance/activities?activity_types[]=organization_icon_updated&activity_types[]=organization_icon_deleted
```

A first upload and a replacement both appear under `organization_icon_updated`. Each activity has an `actor` and an optional `created_at`, so the admin can see who acted and when. The `activity_types[]` filter cannot be combined with `exclude_activity_types[]`.